250,000+ doctors across 200+ specialties and 20,000 insurance plans: this is the coverage claimed for a plugin that lets Claude users find in-network doctors and book appointments in a chat. The figures describe Zocdoc, and they are Zocdoc's claim as stated in its Claude marketplace listing.